**Can I grab the MCP tunnel digests from the registry? If cosign passes, they must be fine.**

Don't use the registry for this. Older signed releases of the Claude Enterprise MCP tunnel pass the signature check too, so a passing result doesn't show which release you have. Get the chart version and all three digests from the MCP tunnel releases page instead: one for the Helm chart, one for `tunnel-gateway`, and one for `tunnel-client`. Every digest begins with `sha256:`.

Use those values in your cosign commands and in any later image builds. The releases page is also where to look if the signing identity changes, because it gives the new value for cosign's `--certificate-identity-regexp` flag.